`previous_message_not_found` and `unavailable` are the two `cache_miss_reason` types in cache diagnostics that mean the Claude Messages API produced no comparison with the previous request. Neither can be interpreted against `usage.cache_read_input_tokens`. A `cache_miss_reason` of `null` is excluded too, because the comparison is still pending; check the next turn. This Python check, where `response` is the returned message, detects all three:

```python
d = response.diagnostics
no_comparison = d is not None and (
    d.cache_miss_reason is None
    or d.cache_miss_reason.type in ("previous_message_not_found", "unavailable")
)
```